A platform engineer's company sends Claude Code traffic through an internal gateway. She assumes that cache figures will be unavailable there, and she has started parsing logs to build a small always-visible indicator for her terminal.

Neither the assumption nor the log parser is needed. In Claude Code v2.1.251 or later, the `Prompt cache (main)` line in `/usage` takes its counts from the cache token fields in the API's responses, so it works on every provider and gateway. If no response has reported cache tokens, the line ends with `no prompt caching reported by the API`.

For the indicator, a Claude Code status line script can read the same numbers from the `prompt_cache` object. The `/usage` line reports requests, the share of input tokens served from cache, misses, and warm or cold status, for the main conversation only.